A print shop owner has several regulars who stopped ordering and time to contact only one today. The review-reputation skill in Anthropic's small-business plugin has an example report with a clear view on who comes first. It treats a customer who told the business what was wrong and then stopped buying as the clearest signal of churn, meaning customer loss. At the sample business Okonkwo Mechanical, that customer is Dana R. She left a one-star Google review on Jul 12 about waiting nine days for a part, and her gap between jobs is 7 months against a normal 3 months. She also has the highest lifetime spend, USD 9,140, but the report says: "Dana is first regardless of value: she told the business what was wrong and then stopped."